`LoadYUVFrame` is a function in the Zoom plugin's Windows Send Raw Video example (anthropics/knowledge-work-plugins) that reads one frame out of a raw YUV file. It opens the file with `std::ifstream` in `std::ios::binary` mode, returning false if that fails, and jumps to the requested frame with `file.seekg(frameIndex * frameSize)`. The Y plane is read first, then U, then V, and the function returns `file.good()`.

```cpp
std::ifstream file(filename, std::ios::binary);
if (!file.is_open()) return false;

size_t ySize = width * height;
size_t uvSize = ySize / 4;
size_t frameSize = ySize + uvSize * 2;

file.seekg(frameIndex * frameSize);

file.read(yBuffer, ySize);
file.read(uBuffer, uvSize);
file.read(vBuffer, uvSize);

return file.good();
```